**Managed hooks and an organization's `ANTHROPIC_BASE_URL`**

*Q: Our credential helper used to see the `ANTHROPIC_BASE_URL` that our org sets in the Enterprise Admin Console. After updating Claude Code it doesn't. Bug?*

It was a deliberate change. Claude Code 2.1.336 (December 3, 2026) changed managed hooks, managed MCP servers and credential helpers so that they no longer get an `ANTHROPIC_BASE_URL` set by an organization managed in Anthropic's Enterprise Admin Console. A helper that relied on receiving that value is affected, as are managed hooks and managed MCP servers that read it.

For troubleshooting, run `/status`. That release added rows there for console-managed organizations, showing the AWS profile the organization chose and how its sign-in relates to your own `ANTHROPIC_BASE_URL`.